A developer running a recipe suggestion app has several API keys spread across staging and production, and after a config mix-up she can no longer tell where a given call actually ran. The Claude API answers this on the response itself. Alongside `request-id` and `anthropic-organization-id`, responses include an `anthropic-workspace-id` header:

```http
HTTP/1.1 200 OK
request-id: req_018EeWyXxfu5pfWkrYcMdjWG
anthropic-organization-id: 0d0e7a3b-52f1-4c7e-9a51-3f6f2f7c1b9e
anthropic-workspace-id: wrkspc_01JwQvzr7rXLA5AGx3HKfFUJ
```

A workspace is the unit that separates projects, environments or teams within an organization. The header's value starts with `wrkspc_` and names the workspace that the API key or access token resolved to. The organization's default workspace is no exception: when a request lands there, its own `wrkspc_` ID appears in the header. Logging that value for each call shows her which environment served it.